**Enforcement keys in Claude Code managed settings**

Claude Code's managed settings, which an organization's administrators deploy and the client enforces, include these keys:

- `permissions.deny` blocks specific tools, commands, or file paths.
- `sandbox.enabled` enforces sandbox isolation.
- `env` sets environment variables and API provider routing.
- `forceLoginMethod` and `forceLoginOrgUUID` set login method and organization restrictions.

Each of these is technical enforcement, so it applies regardless of what Claude decides to do. A managed CLAUDE.md instruction file gives no such guarantee.